For a solo lawyer doing plaintiff-side personal injury, employment or consumer work, Anthropic's litigation-legal plugin (claude-for-legal repository) assumes contingency fees by default. It then asks for the standard percentage, how pre-suit and post-suit rates compare, who advances costs, and at what exposure a case is no longer taken on contingency. Three other options are offered: hourly/retainer, which covers rate, standard retainer and trust-account mechanics, along with flat fee and mixed. These choices form the fee structure question, described as the main driver, in the solo path of the `/cold-start-interview` skill.